**Kubernetes is still new to me. How do I point `kubectl` at the right logs for a Claude Enterprise MCP tunnel we installed with Helm?**

Three pieces do the targeting. The namespace is `mcp-tunnel`, the label `app.kubernetes.io/component=gateway` selects the tunnel pods, and `-c` picks the log: `-c tunnel-client` or `-c mcp-proxy`. This command reads the last 15 minutes of the proxy's log:

```bash
kubectl -n mcp-tunnel logs -l app.kubernetes.io/component=gateway -c mcp-proxy --prefix --tail=-1 --since=15m
```

Swap in `-c tunnel-client` to read the tunnel client's log instead. If your install has another name, put that name in place of `mcp-tunnel` in every step and command, including those in related troubleshooting procedures. Research preview tunnels need release 3.0.0 or later for these commands to apply.